**Five ways a shell command can report failure**

Aiko teaches statistics at a community college and built a homework helper that uses bash code execution through the Claude Messages API. When a run fails, students see one vague notice. She wants a separate notice for each kind of failure and needs the full list of cases.

The Claude Messages API names them in `BashCodeExecutionToolResultErrorCode`, the error code type for a bash code execution tool result. It has five possible values:

```
"invalid_tool_input"
"unavailable"
"too_many_requests"
"execution_time_exceeded"
"output_file_too_large"
```

The type is a choice among these five strings, so Aiko can write a lookup table with five entries and cover every value. She compares each code exactly as written, in lowercase with underscores, and attaches her own student-facing wording to it, for example one notice for `"execution_time_exceeded"` and another for `"output_file_too_large"`.